**Reading a Bedrock request to tell how Claude traffic is routed**

During a code review, one string reveals whether a Claude call on Amazon Bedrock (`bedrock-runtime`) is routed dynamically for availability or kept to a specific geography: the model ID. The text before `anthropic.` carries the whole choice. For Claude Opus 4.6, `us.anthropic.claude-opus-4-6-v1` means the US regional endpoint, and `global.anthropic.claude-opus-4-6-v1` means the global endpoint. The difference affects cost too. Regional endpoints carry a 10 percent premium over global endpoints on Claude 4.5 and later models outside AWS GovCloud, while the `global.` prefix carries no pricing premium.